An organization list that is `[]` or unreadable admits nobody once Claude Desktop on 3P enforces it for Claude Console sign-in, and an unreadable enforcement value is treated as on. Listing the Claude organization's ID is not enough, since the Claude Console organization's ID must be present. Devices need updating first: older versions ignore the setting, and on Linux they can reject the entire file. Anyone whose key was saved by an earlier version signs in again afterward. These cautions apply before enabling `enforceConsoleSignInOrgList`.